**Finance wants a day-by-day cost sheet with input and output tokens priced separately, per workspace and model. Do I need several requests and a join?**

One request to the cost endpoint of the Usage and Cost Analytics API (beta) covers it. Set daily buckets and list all seven dimensions in `group_by`. The last two, `cost_type` and `token_type`, produce the split that finance asked for. With the Python SDK:

```python
import anthropic

client = anthropic.Anthropic()

rows = client.beta.organization.analytics.cost.list(
    starting_at="2026-09-01T00:00:00Z",
    ending_at="2026-09-08T00:00:00Z",
    time_bucket_width="1d",
    group_by=[
        "workspace_id",
        "model",
        "service_tier",
        "context_window",
        "inference_geo",
        "cost_type",
        "token_type",
    ],
    limit=1000,
)

for row in rows:
    g = row.group
    print(
        row.starting_at, g.workspace_id, g.model, g.service_tier,
        g.context_window, g.inference_geo, g.cost_type, g.token_type,
        row.cost.amount,
    )
```

The day is in `row.starting_at`, each dimension is on `row.group`, and the cost is in `row.cost.amount`. The SDK sends the beta header and fetches further pages as you iterate, so `limit=1000` is only the page size. Claude Enterprise organizations get `null` for `workspace_id`.